**When real traffic can start**

Ten minutes after the first new object lands under `slab/` or `safeguards-data/slab/` in your bucket is the earliest point to move beyond non-sensitive test requests in a Claude Platform workspace using the Enterprise Frontier Safeguards beta. While the bucket selection is still pending, Sealed Safety Data might be sent to Anthropic-managed storage. Being brand new doesn't exempt a workspace, and neither does the organization's Legacy Zero Data Retention (ZDR) arrangement. The exception is a workspace already on **Legacy ZDR** that receives its first bucket, whose data Anthropic retains no more than on Legacy ZDR in the meantime.